# Support runbook: three tickets about linking a user profile

These replies are for support staff at a company that builds on Claude Platform and gives end customers enrollment links. Such a link opens Anthropic's Verification Portal, where the customer connects their user profile (the ID that marks their requests) to their Anthropic organization.

## Ticket 1: "It says Admin access needed"

The person who logged in isn't an admin or owner of the selected organization, and only those roles can link a user profile. Offer two routes. They can switch to an organization where they are an admin or owner, or an admin or owner of their Anthropic organization can open the link. A link can be opened more than once before it expires, so the failed attempt didn't use it up. Anyone holding the link can use it until then, so send it only to the end customer it's meant for.

## Ticket 2: "It says This invitation has expired"

The link ran out before an admin or owner opened it and logged in. The portal tells the customer to ask us for a new one, which explains the ticket. Create another link; every call returns a fresh one. Doing so doesn't cancel earlier links that are still valid.

## Ticket 3: "This partner profile is already linked to a different organization"

Each user profile links to a single organization, and the portal refuses a second one. The fix has an order:

1. An admin or owner of the currently linked organization unlinks the profile under **Linked accounts** in the portal.
2. We create a new link and send it to the end customer.